**Q: We get a lot of parts that are close cousins of something we've made before. If `rfq-to-quote` starts from the old part's model, it just edits that model in place, doesn't it?**

No, the original is never overwritten. Starting from a prior part's model is path B of step 7 in the `rfq-to-quote` skill of the Claude for Manufacturing plugin, and for it Claude loads `../design-space-explore/reference/adapt-prior-model.md`. The procedure there is to open the prior model, apply the changes and save the result as new. If someone asks to update the prior part's model in place, the skill tells Claude to decline in one line, since the adapted model is always a new document. When no prior model is available, the step falls back to path C2, building from the drawing, and states the reason.